**Q: I just reinstalled the Claude app in our Slack workspace because it had stopped responding. How do I tell whether that actually fixed it?**

Mention `@Claude` anywhere in the workspace and watch what comes back. When the reinstall worked, Claude Tag adds a reaction to your message and posts a reply. There is one reply that means more work: if Claude says the workspace isn't set up, the Slack workspace has to be paired with your Claude organization again. Pairing is the link between the workspace and the Claude organization, and it starts with a Slack workspace admin sending `@Claude connect` to get a pairing code.